For a meetup talk about the chess-coaching agent he built, a hobbyist prepares a slide summarizing the platform feature underneath, and the row for HIPAA is still blank. The entry for Claude Managed Agents is "Not eligible". The status applies to all Managed Agents sub-features, so no part of the feature is an exception, and the applicable endpoints are `/v1/agents`, `/v1/sessions` and `/v1/environments`. An agent configured visually in the Claude Console falls under the same rule, since the Console builder creates Managed Agents agents. His slide can therefore tell the audience plainly that a workload requiring HIPAA eligibility should not rely on Managed Agents. He also notes that the feature is in beta on the Claude API and Claude Platform on AWS, with the required beta header `managed-agents-2026-04-01`.